The draft skill in the legal-clinic plugin of Anthropic's claude-for-legal repository gives Claude a set response for a document that is outside the clinic's template set: "The clinic's templates don't include [X]. I can attempt a draft from general principles, but flag this heavily — it hasn't been tuned for your practice area or jurisdiction. Better to ask [Professor] if there's an existing template." Here [X] stands for the requested document and [Professor] for the supervising professor.